# Questions about turns and mid-task messages with Claude Fable 5

**The agent wrote "I'll now run X" and then nothing happened. What occurred?**
This is early stopping, a rare behavior of Claude Fable 5 deep into a long session. The turn ended on a text-only statement of intent with no matching tool call. The model may likewise pause for permission when it has enough to go on. Sending "continue" or "go ahead and do it end to end" is sufficient.

**How do I say when a pause is acceptable?**
Include a checkpoint instruction, which spells out the cases that justify stopping:

```text
Pause for the user only when the work genuinely requires them: a destructive or irreversible action, a real scope change, or input that only they can provide. If you hit one of these, ask and end the turn, rather than ending on a promise.
```

**Can the agent tell the user something without ending its turn?**
Yes. For long, asynchronous Claude Fable 5 agents, define a send-to-user tool, named `send_to_user`, whose input is a message shown to the user exactly as written. The agent calls it and keeps working.

**What would it send that way?**
A deliverable, for instance a code snippet or a drafted message, is one case. A progress update with specific numbers is another. The third is a direct answer when the user asks a question mid-loop.

**Does every agent need that tool?**
No. Add it when the product experience relies on verbatim content or direct user interaction while the task is under way. If the agent merely narrates routine progress, the summaries that Claude Fable 5 writes itself are typically adequate.